NVIDIA OpenShell closes a sandbox's open connections whenever it loads a policy. That happens once about 10s after every start and again right after `openshell policy update`. In the claude-quickstarts `openshell/` demo the worker log then shows `stream disconnected; reconnecting`, and `openshell logs` shows `DENIED api.anthropic.com:443 [reason:L7 tunnel closed before inspection because policy changed ...]`. Both are expected. The worker reconnects its event stream and picks up any tool call it missed.